**`allow_on_chats_and_sessions` on a project tag key**

`allow_on_chats_and_sessions` is a boolean field of `BetaProjectTagKey`, the object that describes a project tag key in the Claude Admin API. It states whether the tag key is also allowed on chats and sessions. While the key is archived, the field is always `false`. It appears on each tag key returned by List Project Tag Keys (`GET /v1/organizations/apps/project_tag_keys`), part of the Admin API for project tags that is in beta for eligible Claude Enterprise organizations.